**I'm new to embedding Zoom Phone. Once my script has found the iframe element, can I start sending it commands right away?**

No. Having the element isn't the signal to begin. The Smart Embed postMessage Bridge Pattern, an example in the phone skill of the partner-built Zoom plugin in anthropics/knowledge-work-plugins, gives this operational note: "Call APIs only after iframe readiness callback." Wait until that callback has fired, and then make your Zoom Phone Smart Embed calls. The commands in the example are `postMessage` messages to the iframe, such as `zp-init-config` for initialization and `zp-make-call` for placing a call. The same example explains that Smart Embed's reliability depends on strict initialization order, together with origin validation.